A tech lead at a moving company is drafting guidelines for three Java tools that call the Claude API: a one-off quote script, an endpoint that drafts crew instructions, and a large dispatch service. Each should learn early if a reply is badly typed, but the amount of code to cover differs.

The Anthropic Java SDK can check upfront that a response is completely well-typed, at three scopes:

- **One response object:** call `validate()` on it. This suits the script.
- **One request:** pass `RequestOptions.builder().responseValidation(true).build()` with the call. This suits the single endpoint.
- **All method calls:** set `responseValidation(true)` on `AnthropicOkHttpClient.builder()`, which makes validation the client's default. This suits the dispatch service.

With none of them, the SDK throws `AnthropicInvalidDataException` only when a mismatched property is directly accessed.

```java
AnthropicClient client = AnthropicOkHttpClient.builder()
    .fromEnv()
    .responseValidation(true)
    .build();
```